**Reporting how a particular session ended on a self-hosted runner**

Knowing how one specific Claude Code cloud session ended is not a job for the runner's lifecycle counters in Prometheus, such as `sessions_completed_total` or `sessions_failed_total`. On one-shot runners (`--capacity 1` with the default `--drain-grace-sec 0`), scrapes rarely even catch those end-of-session increments before the process exits. In a Claude Code self-hosted environment, report the outcome from the `post-session` hook. Self-hosted environments run sessions on hosts you operate and are offered to Team and Enterprise plans in public beta.